How should outputs be scored? A developer has three Claude API workloads at a sports statistics site and assumed that a second model call would have to grade all of them when testing cheaper configurations.

In a minimal cost eval, each output is judged by whichever method is cheapest for that workload:

- **Golden answers** to diff against suit the trivia lookups, whose correct answers are known.
- **An automated checker** suits the box-score extractor: JSON validates and required fields are present. For code, the check can be that tests pass.
- **A short rubric** that a person scores each output on suits the match recaps.

A model-graded judge is acceptable when nothing cheaper exists. It is API spend too, though, so it needs approval like the rest of the measurement runs.